Claude Fable 5.2, Claude Fable 5.1 and Claude Fable 5 keep the thinking blocks of all earlier turns by default when those blocks of reasoning are sent back to the Claude API. The same default applies to Claude Mythos 5.2, 5.1 and 5, to Claude Mythos Preview, and to Claude Opus 5.6, 5.5, 5, 4.8, 4.7, 4.6 and 4.5. Claude Sonnet 5.6, 5.5, 5 and 4.6 behave this way too, and so does Claude Haiku 5.5.